Tracking what an agentic loop has spent against its budget is the client's own bookkeeping on the Claude API. One method sums the token usage of every request in the loop. Another applies when a budget is carried across compaction: the developer supplies their figure through `remaining`. Nothing in the response reports the tokens left, neither in the `usage` object nor through an SDK accessor, because the countdown in task budgets (beta, `task-budgets-2026-03-13`) is shown to Claude alone.